**`/.well-known/oauth-protected-resource` in a split-endpoint MCP Tunnels setup**

This metadata document, served by an MCP server, names the resource and its authorization servers. In MCP Tunnels (private beta), which links Claude to MCP servers on a private network, the split-endpoint configuration applies when the auth server sits behind a source IP allowlist. In that case the document must list the tunnel issuer, which is the auth server's tunnel URL:

```json
{
  "resource": "https://mcp.<tunnel-id>.tunnel.anthropic.com",
  "authorization_servers": [
    "https://auth.<tunnel-id>.tunnel.anthropic.com"
  ]
}
```

The `mcp` and `auth` prefixes match route keys in the MCP Gateway configuration.